**MCP Roots: deprecation status**

Roots, the Model Context Protocol (MCP) feature through which a client exposes filesystem directories and files to a server, is deprecated as of protocol version `2026-07-28`. The change is tracked as SEP-2577. Deprecation does not take the feature out right away. Under the MCP feature lifecycle policy, Roots stays in the specification for a minimum of twelve months after the `2026-07-28` revision's release, and only after that period does it become eligible for removal.